A product lead has two projects: a live support console where staff want commentary on every step, and an overnight job that reconciles a retailer's product catalog. Her prototype console on Claude Fable 5.2 still shows gaps, although she applied two fixes. The agent loop appends a reminder after silent steps, and the system prompt asks for an opening line, brief updates and a closing recap.

The gaps are expected. Even with the reminder and the opening and recap text combined, Claude Fable 5.2 makes runs of several tool calls between updates. The model works well on long-running asynchronous tasks, so Anthropic recommends it for work where nobody needs frequent updates. The overnight reconciliation matches that recommendation. For the console, she should plan for several tool calls passing between messages.